`<!-- claude-pr-steward-disable -->` is a marker that keeps PR Steward, Claude's agent for GitHub pull requests, off a pull request from the start. Include it in the description when you open the pull request:

```html
<!-- claude-pr-steward-disable -->
```

If you want to start PR Steward on that pull request later, remove the marker first.